**Recognizing a `user_profile_action_url` response**

A JSON object from the Claude API with `type` equal to `"user_profile_action_url"` carries a link in its `url` field, for example `https://platform.claude.com/user-profiles/enrollment/M3J0bGJxZ2ppMnptbnB1`. The same object includes a timestamp in `expires_at`, such as `"2026-03-15T10:15:00Z"`. An object of this shape is the successful (200) response to `POST /v1/user_profiles/{user_profile_id}/action_urls`, the Create Action URL endpoint of the beta user profiles API.